**Q: Where in the Claude Tag settings do I create a rule that attaches a bundle by channel name?**

That is a channel rule, and an Owner adds it under **Claude's access** at `claude.ai/admin-settings/claude-tag`. One route is the **Channels** tab: select **Add**, then **Add a channel rule…**, choose all workspaces or one workspace under **Applies to**, enter the **Channel name pattern**, pick the **Bundle**, and select **Add**.

Another is the **Auto-join channels** table, found under **Channels** on the **Advanced** tab of the **Slack** page or a workspace's page. Each row is one pattern; select **Add bundle** on the row and pick the bundle. Use **Add pattern** first if the pattern isn't listed. A bundle's own page offers a third route through **Add place**.